**Troubleshooting: browser restrictions in Claude Desktop don't match the admin console**

*Symptom 1: The admin console allows a feature, but it stays off on one computer.*

Check that computer's highest-ranked MDM policy or managed settings file for these keys:

- `browserExternalPageTools`, `disableMobileSimulatorTools`, or `disableBrowserExternalNavigation` (Claude Desktop v4.4212.0 or later)
- `disableRemotePreviewScripts` (Claude Desktop v5.1231.0 or later for the Browser pane)

On those versions, a feature turned off there remains off even if server-managed settings, the ones pushed through the admin console, leave the key unset or allow the feature. The fix is to remove the value wherever it was set. When you do want this lock, don't build it on a user-level `HKCU` registry value.

*Symptom 2: A restriction meant for the Code tab also changed chat and Cowork.*

This is expected for `browserExternalPageTools` and `disableBrowserExternalNavigation`. Either key also restricts Desktop's built-in browser in chat and in Cowork, the part of the app that handles longer agentic work, whether the Cowork session is local, in the full VM sandbox, or remote. Desktop reads the two keys itself, separately from Claude Code, from the admin console or from the machine's Claude Code MDM policy or managed settings file.

*Symptom 3: The browser keys work in Cowork, but other admin-console settings don't.*

The browser keys work because Desktop reads them. Claude Code in a Cowork session on the local machine never fetches admin-console settings, even under a Team or Enterprise sign-in. It reads policy deployed to the machine, unless your Claude Desktop configuration sets `requireCoworkFullVmSandbox`. In a remote Cowork session, Claude Code gets neither admin-console settings nor device-deployed policy.